Searching the web, fetching content, scraping, crawling, mapping and extracting are the tasks that one Claude marketplace plugin lists as its purpose. Its listing says this work goes through a hosted API and calls the plugin an agent-native gateway to the internet. The plugin is Clawifi, from ReARC Labs Inc., and the service behind it is the hosted Clawifi API.